**Q: I've done protocol security for years and never trusted handshake state as much of a barrier. Does the Claude Security attack surface stage agree?**

It does. Protocol session state depth is one of four reachability axes in the Default Attack Surface Reduction stage of Anthropic's Claude Security plugin for Claude Code. It runs from reachable at the first message, to reachable only after negotiation, to reachable only in a deep, established session. Each state transition that an attacker must legitimately drive shrinks the attack surface reachable outside a predefined state machine model.

The stage tells Claude to treat this axis as the weakest of the four, because state machines can often be driven cheaply. The other axes (authentication, interaction and configuration gating) are preferred when available. State depth remains useful for ordering checks inside a pre-auth attack surface.